Two flagged messages trace back to a supply-research agent that a furniture manufacturer runs on Anthropic's Claude Managed Agents service. The developer wants to know which session produced each. The first read succeeds, and the second comes back as a 404 error.

On Claude Platform, the beta Safety Cases API has a route for each outcome. When the read works, the session's ID is in `details.content`, and it is read from there the same way as from a Transcript file, the file for a message that Anthropic writes to a workspace's Case bucket.

The 404 is a known behavior: some flagged messages from Managed Agents sessions return it. For those, the developer opens the Transcript file in the Case bucket of the workspace and takes the session's ID from that file.